**Got `bundle_limit_exceeded`. Which endpoint deletes a Claude Tag bundle?**

*Hit some cap on bundles. What's the number, and what do I call to free up room?*

The code `bundle_limit_exceeded` means your organization has 400 or more bundles. To resolve it, delete a bundle, and do that in claude.ai, because that's where Claude Tag bundles are deleted.

The Claude Tag API, in beta for organizations on a Claude Enterprise plan, has `DELETE` requests for things that belong to a bundle: a credential, a domain entry, or a target (the attachment to a channel or workspace). Those don't remove the bundle itself. To choose which one to delete, list your bundles with `GET /bundles`. Lists return 20 items by default, so send the response's `next_page` value as the `page` parameter to see more.